**Plugins API rate limits?**

The Plugins API, available to Claude Enterprise organizations, applies three limits per organization:

| Requests | Limit per minute |
| --- | --- |
| Reads: every `GET` endpoint, plus marketplace validation | 300 |
| Writes | 60 |
| Marketplace validation, across both validation endpoints | 10 |

Writes are creating a plugin or version, changing the served version (the one members get), deleting, setting or removing an installation setting, and updating a marketplace.

Marketplace validation, which checks marketplace content before you connect it, is subject to two limits: its own 10 per minute and the 300-per-minute read limit. Both are checked before the request body is read.